Diego maintains firmware for a hobbyist weather station. On a contribution from a fork, a check showed a message he had never seen: **Cannot tell who wrote this change**. He started digging through commit history and guessing at fixes.

The message is a title of the Claude Approvals check, which reports who still has to approve a pull request under the repository's policy file, `.claude/approvals.yml`. It can come up with a rule that uses `"!pr/authors"`, where an approval seat excludes authors. A maintainer, meaning someone with write access, who isn't a known author can approve to fill such a seat.

For this title, the steps to follow are in the check's summary. Diego finds **Claude Approvals** in the list of checks at the bottom of the pull request's **Conversation** tab, opens its summary, and follows what it lists.